# Decision guide: where to set `crossSessionInbound` to `accept`

In Claude Code, `crossSessionInbound` decides what a session does with messages from your other sessions: `accept` delivers them, `hold` withholds them, and `refuse` drops them. A process that runs with nobody watching needs this value to take messages unattended:

```json
{
  "crossSessionInbound": "accept"
}
```

The right place for it depends on what is receiving.

**One `claude -p` worker should take messages.** Put the value in that worker's `--settings`. It wins even when the project's `.claude/settings.json` sets `hold` or `refuse`. It does not win against a `hold` or `refuse` in managed settings or in `.claude/settings.local.json`; those still apply.

**Your sessions in general should take messages.** Put the value in `~/.claude/settings.json`. A `-p` worker picks it up, and so do your other sessions. This location is weaker against the project: a project's `hold` or `refuse` is not overridden.

**An Agent SDK app on macOS or Linux should hear from sessions with a different config directory.** Put the value in the SDK's `settings` option. Claude Code v2.1.349 and later can refuse such messages when the app sets `CLAUDE_CONFIG_DIR` and excludes the `user` setting source. Choose `accept` here only when you trust the sessions that can message the app.

| Location | Reach | Beats `hold` or `refuse` in the project's `.claude/settings.json` |
| :- | :- | :- |
| Worker's `--settings` | That worker | Yes |
| `~/.claude/settings.json` | Your other sessions too | No |

Cross-session messaging itself needs Claude Code v2.1.224 or later on macOS, Linux and WSL 2, or v2.1.234 or later on native Windows.